**The "Connectors" menu in a Claude chat**

"Connectors" is an entry under the "+" button on the lower left of Claude's chat interface. It lists the connectors you have configured, including custom connectors that link Claude to remote MCP (Model Context Protocol) servers. Each one has a toggle, and the toggles enable or disable connectors per conversation.